# Architecture review: a contract-field extraction loop on Claude Haiku 5.5

**Proposal.** A pipeline pulls dates and party names from thousands of supplier contracts. Each contract gets an agentic loop, a series of model turns on one task, and the loop returns earlier `thinking` blocks with every request. It ran on Claude Haiku 4.5.

**Model fit: accepted.** Extraction at this volume is the high-volume, latency-sensitive work that Claude Haiku 5.5 is designed for, alongside classification, routing and subagent tasks.

**History handling: change required.** The loop currently overwrites its first user turn with a progress note. On Claude Haiku 5.5, altering an earlier turn invalidates the thinking blocks, and this loop sends them back. Progress notes must be appended as new turns.

**Budget signal: change recommended.** The proposal assumes that context awareness tags are injected, as they were for Claude Haiku 4.5. Claude Haiku 5.5 doesn't receive them. If the team wants the model to work against an explicit budget for the loop, task budgets provide one; the feature is in beta.

**Output limit: change required.** The inherited `max_tokens` remains a valid value, yet it was sized for a short list of fields. Thinking tokens are counted against it, so a turn could end after a `thinking` block with no extracted text.

**Sizing figures: redo.** Every token number in the proposal was measured on Claude Haiku 4.5. The tokenizer in Claude Haiku 5.5, the one Claude 4.7 and later models use, counts the same contract as approximately 30 percent more tokens, varying with content. Recount sample prompts, then update `max_tokens` and the cost estimate.